Managing a pdf.net library from Claude involves ten named tools. Listing and searching go with `list_document_tree` and `find_in_documents`. Arranging the library goes with `create_folder`, `move_resource`, `rename_resource` and `delete_resource`. Bringing a file in and taking one out go with `import_file_from_url` and `download_pdf_document`, and the remaining two are `open_pdf_document_manager` and `get_profile`. The whole group belongs to PDF.net, a plugin in the Claude marketplace.